**No error code in the details means the response is malformed, right?**

*I assumed every activate failure for a customer-owned bucket has `error.details.error_code`.*

Not all do. In Enterprise Frontier Safeguards (beta), some errors from the Admin API's External Storage activate request omit it, and you read those by HTTP status.

A 400 without a code means Anthropic refused one of your bucket's identifiers. For Amazon S3 that's the AWS account ID, bucket name or region; for Google Cloud Storage it's the region, project number or bucket name. The `message` says what to do.

A 503 without a code means Anthropic couldn't run its check. Try again in a few minutes, and tell your Anthropic account team if it keeps happening. With an Amazon S3 bucket, the attach request can return this 503 too.